**Every endpoint says the Compliance API is not enabled. Is my key bad?**

*First day with the Claude Compliance API. Whatever I call returns a 400 `invalid_request_error`:*

```text
Compliance API is not enabled for this organization
```

Your key is valid. The message means that the Compliance API is off for the organization, or parent organization, that the key belongs to. All endpoints answer this way until the API is enabled, and the error returns if an administrator later switches it off. Get the API enabled, then resend.

One exception exists: for a linked Claude Console organization with Enterprise Frontier Safeguards, certain endpoints keep working while the parent's Compliance API is off.